Three things feed the `anthropic-beta` header for an Amazon Bedrock memory store managed by the Anthropic Terraform provider: `managed-agents-2026-04-01` (included every time), the provider-level `betas`, and an optional list on the resource itself. Editing only that last list results in an in-place update. Should the API cease to accept a value in it, the fix is to correct the list and run `terraform apply -refresh=false`. The resource-level list is the `betas` argument of `anthropic_beta_bedrock_memory_store`.